**A test assertion that fails once server tools are added**

A test might assert that the output count in a Claude API response never goes above the request's `max_tokens`. The assertion can break when server tools are involved, and this doesn't signal a bug. One request with server tools may involve several calls to the model, which lets the reported figure pass the limit. The response field that shows the larger number is `usage.output_tokens`.